**Checklist for organization owners after the Claude Security move**

This list is for organizations whose projects came from the earlier version of Claude Security, which is in beta on Claude Enterprise plans.

**By January 12, 2027: unmoved projects.** Contact your account team or Support by this date if you still need findings from a project that wasn't moved. Anthropic will begin deleting the earlier version's projects, findings and scan history on January 21, 2027, though backups and scan session records may be kept longer. Projects in the new experience are unaffected.

**Owners.** A move normally preserves owner and sharing. Where the owner had already left the organization, someone the project was shared with, or an organization owner, received it. To reassign, the owner or someone with "Manage all projects" clicks "Share", opens the role menu beside the new owner's name, and clicks "Transfer ownership".

**Viewers.** Review who has "View all projects". These members can see moved projects that used to be private, findings included, even for repositories they can't access on GitHub.

**Project webhooks.** These were copied where possible, and Slack ones work unchanged. The others have a new signing secret and Standard Webhooks signatures. Until updated, a receiver that checks signatures refuses messages, which are dropped after a few retries. To update one, open Webhooks, click "Rotate signing secret," copy the secret (it appears once), add it to the receiver with a Standard Webhooks check, turn the webhook on if it's off, and click "Send test event."

**Organization-wide webhooks.** None were copied. An organization owner recreates them on the Webhooks page by choosing "All shared projects."